**Is there something I can write once about my studies and goals, then reuse whenever I work with an AI?**

Yes. Claude Academy's AI Fluency for Students course has learners create a personal learning context document. It is a reusable record of your learning context and your goals, and its purpose is to guide your future AI collaborations. The course treats this as a foundational exercise in its lesson on the 4D Framework, also known as the AI Fluency Framework. One warning comes with it: always be careful when sharing information with an AI or with any computer system. Protect your own privacy, and protect the privacy of other people as well.